A configuration error in Claude Desktop on third-party (3P) means that the app read its configuration but can't use it. One example is a required key for the chosen provider that is missing or invalid. Another is an `inferenceProvider` value that the app doesn't recognize, when it is set by a macOS configuration profile, by Windows policy under `HKLM`, or by the root-owned policy file on Linux.